A support engineer, Chiara, receives a bug report about her company's Windows meeting app: when a user drags the window during a screen share, a leftover image of the shared content lingers.

The Zoom plugin's Custom UI architecture page explains this behavior in the Zoom Meeting SDK for Windows. With Direct3D, the swap chain's presentation is tied to the window's screen position through DWM (Desktop Window Manager) composition. When the parent window moves, the SDK's child HWND (window handle) moves with it automatically. The D3D swap chain, however, may not update its DWM surface coordinates immediately, and this lag causes "ghost frame" or "stale composition" artifacts.

The fix is `HandleWindowsMoveMsg()`, a method of the share render interface `ICustomizedShareRender`. It tells the SDK to force a re-present at the new coordinates. Chiara can ask the developers whether the app calls it when the window moves.